Clearing a plugin out of Slack takes both API calls and claude.ai. After dropping it from pipeline lists so it can't be re-added, list the Bundles that load plugins into Claude's sessions, read each one's plugins, and remove it wherever it appears. Switch to claude.ai for a Bundle the API refuses to change. Use claude.ai as well for attachments those reads can miss: all of Slack, a workspace, or a channel where an admin or member added it. A session already running might still keep it. The calls belong to the Claude Tag API (beta, Claude Enterprise only).